**Every time I give my Claude assistant a new tool, am I going to be rewriting the message-handling code? It sounds like a lot of plumbing to maintain.**

No rewrite is needed once the basic infrastructure exists. In the Python code from the Claude Academy course on Claude with Google Cloud's Vertex AI, that framework handles message passing, tool result formatting and conversation flow automatically.

Your work for a new tool comes down to three items: adding its schema to the `tools` list in the conversation function `run_conversation`, adding a case for it in the dispatcher function `run_tool`, and implementing the tool function. This makes it easy to build assistants that perform multiple related tasks in sequence, such as calculating a date with `add_duration_to_datetime` and then passing it to `set_reminder`.